**Reaching a cloud-hosted MCP server from the Claude Agent SDK**

When a Model Context Protocol (MCP) server lives in the cloud or fronts a remote API, there is no local command to launch. You give the Claude Agent SDK the server's address in `url`, then say how to talk to it in `type`. Two values apply to remote servers: `"sse"` selects the SSE transport and `"http"` selects streamable HTTP. In Python, an SSE entry looks like this:

```python
mcp_servers={
    "remote-api": {
        "type": "sse",
        "url": "https://api.example.com/mcp/sse",
    }
}
```

Check the server's documentation to learn which transport it supports.